**My coworker can pick Stable or Latest in Claude Desktop at home, but I have no such option on my work laptop. Is it a paid feature?**

No, release channels are available on all plans, in Claude for Mac and Claude for Windows version 4.29.0 or later. Several situations exclude them:

- **Managed computer:** if your IT team has set any Claude policy, Release channel doesn't appear, and the app follows Stable even if you chose Latest before.
- **Cloud provider:** when you use Claude Desktop on a cloud provider, the setting doesn't appear and IT sets the channel.
- **Linux or Microsoft Store installs:** channels aren't available.
- **Outdated version:** update to 4.29.0 or later.

On a work laptop, check for an IT policy first.